A knowledge-management lawyer has rewritten a Claude for Legal skill so thoroughly that it now handles every case a plugin-wide safeguard used to catch. The safeguard looks redundant to him, and he is tempted to delete it. The contributing guide in Anthropic's anthropics/claude-for-legal repository rules that out: "Do not remove the shared guardrails from CLAUDE.md." `CLAUDE.md` is the plugin-level file holding those guardrails and the practice profile, and the guide calls it the safety net that catches what a skill's own `SKILL.md` instructions missed. Strengthening a skill does not retire that layer. In the guide's words, "The net stays. The goal is a skill that doesn't need the net, not a plugin without one." He submits the improved `SKILL.md` and leaves the guardrails in `CLAUDE.md` as they were.